Noor, an operations lead at a catering business, is tidying the company's Retool workspace after a reorganization. Several old automated processes seem unused. She wants to see them all, look closely at the doubtful ones, and remove what nobody needs.

The Retool plugin for Claude includes three tools named for workflows, one for each step:

```
retool_list_workflows
retool_get_workflow
retool_delete_workflow
```

Read by name, `retool_list_workflows` lists the workflows, `retool_get_workflow` gets a single one, and `retool_delete_workflow` deletes one. These three are the full workflow set among the 23 tools on the plugin's Claude marketplace listing.

That listing, at claude.com/marketplace/plugins/retool, says the plugin connects Claude directly to a Retool workspace and lets users run admin operations from Claude Chat or Code. Noor follows its "Add to Claude" link to get started.